A software developer shelved an idea for analyzing very long documents because the language models she tried could not take in a whole file. She wants to know whether anyone got past that limit. Steno, a legal support company, met the same obstacle. It had explored AI solutions in the past, but at first legal transcripts, which might each be hundreds of pages long, were too long for the available LLMs (large language models) to handle. What changed was the context window, the amount of text a model can work with at once. Once Claude's 200K context window hit the market, the Steno team knew it had the tools needed to realize its product vision. Steno chose Claude 3 Opus to drive the product, a transcript analysis platform named Transcript Genius.